A media buyer at a travel agency already has a Facebook campaign for island tours and wants to add fresh QuickDesign creatives to it instead of starting another campaign. The QuickDesign CLI can publish into an existing Meta campaign, and optionally into an existing ad set, once he has their ids.

```bash
quickdesign meta campaigns --account act_X --human
quickdesign meta adsets --campaign <campaignId> --human
quickdesign meta publish … --campaign-id <id> [--adset-id <id>] …
```

He runs the first command with his ad account id to find the campaign. With that campaign's id, the second command lists its ad sets. He then adds `--campaign-id` to `quickdesign meta publish`, together with his other publish flags. The `--adset-id` flag is optional, and he includes it when the new ads belong in one particular ad set. His Meta account must already be connected in the QuickDesign app for any of these commands to work.